A nightly reporting job at an insurance brokerage had been pulling Zoom Contact Center data without trouble, then began returning 401 errors the week the IT department reassigned account administrators. Nobody had touched the code, so the operations analyst who owns the job suspects the reshuffle. The Zoom plugin, a partner-built Claude plugin, supports that suspicion in its Contact Center reference. For 401 errors from the Contact Center API, it advises confirming that the account context has not drifted, because owner or admin reassignment can break behavior. It also advises regenerating the token after any change to scopes or roles. The analyst therefore checks who now owns and administers the account, compares that with the identity behind the job's token, and generates a fresh token once the roles and scopes are set as needed.